An admin who wants a Claude Enterprise group's unified Claude total, its chat and sessions split, and an estimate for the sessions within it needs three data sources. Unified Claude combines chat and Claude Cowork, and most of that usage is reported on the "Chat and Cowork unified" line. The total on that line by member and day is in the Analytics API's beta usage and cost data, and the split for matching members and days is in its activity data; only the Primary Owner can enable this API. Per-request cost estimates for cloud sessions come from OpenTelemetry.